Four short names are open to every user as skill IDs on the Claude API: `pdf`, `docx`, `xlsx`, and `pptx`. The developer does not build or maintain the folders of instructions, scripts, and resources behind them, because Anthropic does that. A request pairs one of these names with `"type": "anthropic"` in its `container` parameter and includes the code execution tool. These are the Anthropic Skills, the pre-built kind of Agent Skill.